The founder of an invoicing service wants to estimate costs for a bookkeeping agent. Some of its time goes to waiting on its own background jobs, and some goes to waiting hours for a manager to approve a payment. She needs to know which waits are billed as running time.

For async tools in Claude Managed Agents (beta, header `managed-agents-2026-04-01`), where the agent makes tool calls from short scripts and keeps working meanwhile, the session's status decides it. Session runtime accrues while the session is `running`. That includes time in which the agent does nothing but wait for a script or for a call that the server runs.

A call that waits on the client is different. It accrues no runtime once nothing else runs and the session is idle. The manager's slow approval thus adds no runtime in an idle session, but runtime continues if other work keeps the session `running`.